**Q: Image block or text block first? Computer use, user turn with both.**

Text first. When you build the `content` array of a user turn for the computer use tool on the Claude API, put the instruction ahead of the screenshot:

1. Text block: "Click the Export button in the toolbar."
2. Image block: the screenshot of the desktop.

The order matters for click accuracy. A model such as Claude Opus 5.5 clicks more accurately when it already has the description of the target before the image is processed. If your code appends the screenshot first and the instruction afterward, swap the two.